Blocking malicious skills, preventing data leaks and protecting secrets are the three protections that one entry in the Claude plugin marketplace promises for AI agents. That entry presents the plugin as a security guard for agents and calls it an AI-agent security framework. The plugin is GoPlus AgentGuard, and these descriptions are the claims of its own marketplace listing.